**`encrypted_code_execution_result`**

`encrypted_code_execution_result` gives the output and exit code of Python code that Claude ran with the code execution tool, with standard output in encrypted form. The Claude Messages API returns it in place of `code_execution_result` when the code called the web search tool. There is no `stdout` field; `encrypted_stdout` takes its place. The block also has `stderr`, `return_code`, and a `content` array of `code_execution_output` blocks that carry a `file_id`.

```json
{
  "type": "encrypted_code_execution_result",
  "encrypted_stdout": "...",
  "stderr": "",
  "return_code": 0,
  "content": [{"type": "code_execution_output", "file_id": "..."}]
}
```